While building a bike-repair scheduling app, a developer searches Anthropic's button markup for an Anthropic web address to send users to and finds only two relative paths. That is the intended pattern. In the Claude Platform OAuth samples, each button's `href` is a route on the developer's own back end, and that route begins the flow.

```html
<a class="claude-button" href="/auth/claude">…</a>
<a class="claude-button" href="/claude/billing/link">…</a>
```

The first, on the sign-in button, starts signing in with Claude. The second, on the "Link your Claude organization" button, starts the Linked billing approval. The logo and words are left out above. The app's server has to provide whichever route its button points to. Endpoints, parameters and behavior can change while Claude Platform OAuth is a Beta Service, and it might not be suitable for production use.